**The 99th percentile as a starting point for an agent's token allowance**

The 99th percentile of per-task token spend is the recommended opening figure when limiting how much work a Claude agent loop does. Finding it takes measurement: typical tasks are run with no allowance configured, and each task's total tokens are logged. A guessed or one-size default is a poor substitute, because the right amount depends on how much work the loop currently performs. The figure goes into `output_config.task_budget.total`, part of the beta task budgets feature of the Claude Messages API (`task-budgets-2026-03-13` header). After observing how the chosen model, for instance Claude Sonnet 5.5, reacts, raise or lower it.